Designing a database table for a music-practice app's admin history, a developer wants a column linking each Activity Feed event to its position in Anthropic's tamper-evident log. She is unsure which rows get a value and how a missing one appears.

The field is `transparency_log_leaf_index`, an integer on events from `GET /v1/compliance/activities`. It belongs to the Access Transparency transparency log (beta), where a leaf is an event's entry in the log. Only `anthropic_access` and `cmek_preserve` events carry it, whenever they have a leaf. Other activity types never do.

When an event has no leaf, the key is left out entirely instead of being set to `null`. Her column should be nullable, and her import code should handle an absent key and a `null` value identically, as a robust verifier does.